Opener trimming, the deletion of instructions from the start of an agent's prompt, leaves the bill unchanged when per-run cost is bound by turn count and context growth. This holds even for instructions the model was following. In one measured case from a cost-reduction search for a Claude app, the deleted text included a plan-file instruction obeyed in 17 of 20 runs and a forced-reasoning ritual that was fully ignored. Removing all of it produced no savings.